To see the competition within an indication, an analyst may want it arranged by phase, company or mechanism, and may also want counts and aggregations across linked life sciences records, known as an entity graph. Both capabilities, competitive landscaping by indication with those three groupings and counting or aggregating over the graph, are listed for the Maven Bio connector in the Claude marketplace.